Multiagent orchestration in Claude Managed Agents lets the agent of a session hand work to other agents, either as subagents or in workflows. It also lets that agent consult an advisor model. Dynamic workflows are one part of the feature: they are programs, written by an agent, that run many agents in the background and combine their results.